The Zoom plugin, found at `partner-built/zoom-plugin` in `anthropics/knowledge-work-plugins`, is installed by installing its directory as a local Claude plugin. Two files in that directory define the setup. The plugin manifest is `.claude-plugin/plugin.json`, and the Zoom MCP connectors that ship with the plugin are defined in `.mcp.json`, which sits at the top level of the directory.

```text
Zoom Plugin/
├── .claude-plugin/plugin.json
├── .mcp.json
```